**Dashboard badge never turns to "canceled"**

*Our internal dashboard is written in Go. It cancels a Claude message batch, then shows a gray badge if the returned status equals "canceled". There's no error, yet the badge never appears. Did the cancel fail?*

The cancel succeeded, and the comparison is what's wrong. When `client.Messages.Batches.Cancel` in the Claude Go SDK returns without an error, the batch object it hands back has a `ProcessingStatus` of `"canceling"`, not `"canceled"`.

```go
canceled, err := client.Messages.Batches.Cancel(ctx, batch.ID, anthropic.MessageBatchCancelParams{})
if err != nil {
    log.Fatal(err)
}
fmt.Println(canceled.ProcessingStatus) // "canceling"
```

Make the badge react to `"canceling"`. The word "canceled" does appear in the Message Batches types, but for an individual request's result: `anthropic.MessageBatchCanceledResult`, which you can meet while reading results with `ResultsStreaming`.